**Two things a self-hosted tool call must not reach**

Preventing a script from approving itself on a cloud-hosted worker comes down to where its tool calls run. The location should offer no access to the cloud metadata server and no access to the worker's cloud credentials. Otherwise a script could use those credentials to confirm a call that it made. This guideline concerns a self-hosted worker's AWS or Google Cloud credentials in Claude Managed Agents (beta) sessions that use async tools.